**Q: In calibration I get challenged on claims I can't back up, and my reviews ignore what we discussed last cycle. How do I prompt Claude Cowork to avoid both problems?**

Two instructions in the prompt address this. First, require linked evidence for every claim. Each statement in the performance review draft then points to something concrete, which makes it defensible in calibration. Second, tell Claude Cowork to draw on the growth areas from each person's last review. With that prior context, the review tracks progress over time instead of giving a snapshot of one quarter. You can phrase both together: "draft the review in our framework with evidence linked for every claim, drawing on their work this quarter and their last review's growth areas." Keep last cycle's reviews in your working folder.